Three scopes of spend limit exist for Claude Models on Google Cloud (Anthropic managed), each matched to whose spend is being restricted:

* **Monthly spend limit** in the Claude Console covers the whole Anthropic organization.
* A workspace limit covers one workspace, and any workspace can have one apart from the Default Workspace.
* A limit on the Anthropic organization of a separate Google Cloud project covers one team, once the team has been given that project.